**How do I know whether a message in a Compliance API local session transcript was really captured by Anthropic or came from somewhere else?**

Read its `provenance` field. A `null` value, the common case, means verified content captured by the Claude API. Otherwise it is an object, and its `type` names the exception:

- `content_unavailable`: the content cannot be returned. The `content` array is empty, and `provenance.reason` explains why.
- `client_asserted`: an assistant message that the client supplied as conversation history and that matched no captured response. Its authorship is unverified.
- `synthetic_marker`: a record that the endpoint generated itself, such as the stand-in for the system prompt.

Local sessions are those that run on users' machines, and their endpoints are available only to Claude Enterprise organizations.